**During our pilot we pushed a user-level Claude Desktop profile to some Macs. Now we're adding a computer-wide one. Is it fine to leave both in place?**

Consolidate them. Each Mac should receive one Claude Desktop machine profile (a profile your MDM installs for the whole computer), and that profile should contain the complete configuration. For the pilot Macs that still carry a user profile for the app, the order matters: first copy any keys you still need from the user profile into the machine profile, and then remove the user profile. That leaves all of the Mac's managed Claude Desktop keys in a single location.